**I'm new to admin work on claude.ai. What has to be in place on the Claude side before I set up PR Steward?**

Start by confirming that your Claude organization, the one you manage at claude.ai, qualifies for PR Steward, the feature that pushes commits to pull requests to address review feedback. Then make sure the organization has two things:

- **Usage credits.** PR Steward's work is paid for from these.
- **The GitHub connector.** Turn it on under **Organization settings > Connectors**. Once it's on, people in your organization are able to connect their GitHub accounts to Claude.

Have both ready before you begin turning PR Steward on.